An IT team that decides which app version to require on iOS devices has one number to know for chat search privacy under customer-managed encryption keys (CMEK) on Claude Enterprise: 1.260916. Below it, the words a member enters in chat search are sent in the request URL and might be logged outside the customer's key. From that version on, chat search terms stay out of the URL. The app in question is Claude for iOS, and members on earlier versions need to update it.